**Users of my recipe app keep saying "the second dish" or "the earlier one" about photos from previous messages. How should I structure the conversation for Claude?**

Give each photo a name when it first appears. On the Claude API, place a short text block such as `Image 1:` or `Image 2:` directly before each `image` block. Your prompt and any later turn can then refer to a photo by that label.

When a user adds more photos, put them in the new `user` turn in the same labeled form. The older ones stay in their original turns of the conversation history. Claude has access to every image from earlier turns, so a follow-up like "Are these similar to the first two?" works without repeating them in the new turn's content.